**Grafana (self-hosted) plugin: does Anthropic host the Grafana MCP server somewhere in the cloud?**

No. The Grafana server component of the Grafana (self-hosted) plugin for Claude Code runs on your own computer; the plugin's marketplace listing labels it "Runs on your computer". What gets run is the official `grafana/mcp-grafana` Docker image, started locally in Docker, and Docker is one of the plugin's requirements. This local component is the Grafana MCP server, the piece that connects Claude Code to your live Grafana instance.